**When long prompts are metered at the same rate as short ones**

An administrator may find that very long Claude Haiku 5.5 prompts are being metered at the same rates as short ones on a Claude apps gateway, even though the model's list price rises above a token threshold. One cause is a custom pricing row. The gateway's meter prefers a matching row over list price, and that row's rates hold however long the prompt is, unless the row includes the `long_prompt` setting. These rows live under `pricing.overrides`, supported from v2.1.227.